Two developers bring an IT administrator, Graham, the same complaint: Claude Code won't run their mods. Their debug logs show different text after `not loaded:`, and he needs to work out which setting is responsible in each case.

The first log says `disableAllHooks in managed settings`. That refusal means the organization turned off hooks from installed plugins, so the cause sits in the managed settings.

The second log says `only managed plugins and built-in plugins run`. This one has two possible causes: `allowManagedHooksOnly` is set, or `disableAllHooks` is set in a settings file other than managed settings.

For the second developer, Graham checks whether `allowManagedHooksOnly` is set, then looks for `disableAllHooks` in the non-managed settings files. Both refusals appear in the Claude Code debug log after `hooks module`, the mod's name, and `not loaded:`.